**Q: I'm new to the Zoom Meeting SDK on Windows and my app "doesn't work." Does the Zoom plugin for Claude have any way of narrowing down what kind of problem I have?**

It does. The Zoom plugin, kept under `partner-built/zoom-plugin` in Anthropic's knowledge-work-plugins GitHub repository, includes a troubleshooting checklist for the Zoom Meeting SDK for Windows, and it starts by sorting problems into two groups. Build issues are problems during compilation, the errors that Visual Studio reports. Runtime issues show up when you run the executable, for example when authentication or joining a meeting fails. Decide which group your symptom belongs to first: an error such as `C2061` or `LNK2019` is a build issue, while an authentication timeout is a runtime issue.